Analyzing finances and organizing transactions from inside Claude are two of the stated purposes of linking a Mercury account. Three tools deal with transactions: listTransactions, getTransactionById and updateTransaction. Four deal with accounts: getAccounts, getAccount, getAccountStatements and getCashflowSummary. These seven tools are among those published for the Mercury plugin in the Claude marketplace.